**Zoom Contact Center entry IDs: one variable each for chat, video and Virtual Agent, with the last one optional?**

That is correct according to the contact-center skill of the Zoom plugin in Anthropic's knowledge-work-plugins repository. It lists three variables for entry-point routing. `ZCC_CHAT_ENTRY_ID` is needed for web/chat entry flows and routes the chat entry point. `ZCC_VIDEO_ENTRY_ID` applies to video engagement flows and routes the video entry point. `ZCC_ZVA_ENTRY_ID` handles Virtual Agent entry routing and is marked optional. All three values come from one admin location: Contact Center Admin -> Flows -> Entry Points.